**Q: Zoom Meeting SDK, Windows, raw audio. Does `GetBufferLen()` on `AudioRawData` give me a count of samples?**

No, it gives the buffer length in bytes. The Zoom plugin in Anthropic's knowledge-work-plugins repository documents four methods on `AudioRawData` in its Meeting SDK Windows reference. `GetBuffer()` returns the audio buffer itself as a `char*`. `GetBufferLen()` returns that buffer's length, measured in bytes. `GetSampleRate()` reports the sample rate in Hz, and `GetChannelNum()` reports the number of channels. Those last three methods, the length, the sample rate and the channel count, all return `uint32_t`; only `GetBuffer()` returns a pointer.